# Questions and answers: when downtime data is missing or unfinished

These answers cover how the skill `daily-production-report` behaves under version 3 of the downtime record contract in Anthropic's claude-for-manufacturing plugin. A downtime record describes one machine stoppage, and the skill `breakdown-diagnosis` emits it.

**What does the report show if no downtime records arrived?**
It degrades and states that downtime data was not available. The contract's instruction is "Never render an empty section", because readers take an empty section to mean that there was no downtime.

**Can a record without `safety_flagged` be assumed safe?**
No. An absent `safety_flagged` field blocks. The report treats the safety flag as unknown and says so, and it never treats the gap as false.

**What if the flag is present but the explanation is not?**
On a version 2 record, a missing `safety_reason` degrades. The report displays the flag and notes that no reason was recorded.

**Where does a machine that is still down appear?**
The contract's worked example covers this with a diagnosed spindle failure whose `ended_at` is null. The record is appended as a `downtime_events` row, and the exceptions section leads with it because the machine has not restarted.

**Is that ongoing stoppage counted as zero minutes?**
No. It is priced as "unpriced so far".

**How is its cause worded?**
The diagnosis in the worked example is advisory, with `diagnosis_state` set to `advisory` and the technician not yet finished. The report gives the leading cause together with its confidence and its `advisory` state, and it does not present that cause as the established reason for the stoppage.